A freelance consultant creates an agent from his terminal and gets an id back. He opens the web dashboard to show a client, and the list is empty. The request succeeded, yet the agent seems to be gone.

The likely cause is the workspace. In Claude Managed Agents, every object created with an API key lands in the workspace that the key belongs to, and the Console displays only the workspace currently selected. The API reference in Anthropic's launch-your-agent skill gives this as the answer to "I can't see it in the Console."

The consultant needs the Console set to the workspace that owns his key. To head off the confusion, the skill tells Claude to have the founder note which workspace the key belongs to at the moment it is created.